**Is there a way to see which of my business's payments the bank might question, before it actually writes to me?**

That is the job of orla-recipe-bank-eyes-check, a skill in the Orla Finance Ai Recipes plugin on the Claude marketplace. It reads a business's own bank statement the way the bank's reviewers might, ahead of any question from them. The result is a list of the payments that a bank may ask about. Beside each payment, the skill names the document that explains it, or marks it 'not found'. The entries carrying that mark show you which payments the skill could not match to an explaining document.